Auto is the model picker entry for a model router that Anthropic introduced in beta for Claude Enterprise on December 14, 2026. A model router is a feature that chooses which Claude model handles a chat. This one works in the unified Claude experience, the setting that brings chat and Cowork together. Anthropic announced it in an article titled "Introducing a model router for Claude Enterprise."